**The `authMethod` field of `claude auth status`**

`authMethod` is a field in the JSON that the Claude Code command `claude auth status` prints when it reports authentication status. The field holds one of six values: `none`, `claude.ai`, `oauth_token`, `api_key`, `api_key_helper`, or `third_party`. JSON is what the command produces by default, so the field appears without any extra flag:

```bash
claude auth status
```